Finding content in Cloudinary can be approached by listing or by searching. For search, the tools are `search-assets`, `visual-search-assets` and `search-folders`. For listing, there is one tool each for images, videos, files and tags: `list-images`, `list-videos`, `list-files` and `list-tags`. All seven come with the Cloudinary Asset Management MCP Server, the server offered in the Claude marketplace under the title Cloudinary Asset Management.